A board-game rules assistant runs on Claude, and its product manager has penciled in a dashboard that would chart the safety data once it lands in the company's Google Cloud bucket.

The dashboard should come off the roadmap. With customer-owned storage in Enterprise Frontier Safeguards (beta), a workspace's Sealed Safety Data sits in a Google Cloud Storage bucket in the customer's own cloud account, but the customer's team can't read it. Owning the bucket determines where the data is kept and gives no ability to read it.

What the team can schedule is the setup, which has three parts in order. First, check the Google Cloud organization policies. Second, create and test the bucket. Third, use the Cloud Storage bucket in a workspace. Anthropic advises reading the instructions for that third part before starting on the first.